Halfway through an afternoon, a curriculum publisher redeploys its backend. The process that was watching a Claude Managed Agents (beta) session dies, along with its in-memory list of jobs. The agent had started several dynamic workflow runs, which are runs built for work with many pieces, to check lesson files. The developer looks for a call that returns the session's runs.

No endpoint lists workflow runs. The session's event history fills the gap. After reconnecting, list the session's events with `types[]` set to `workflow_run.created` and `workflow_run.status_ended`. A run with a created event and no ended event is still open. In Python, with `events` holding the listed events in order:

```python
open_runs: set[str] = set()
for event in events:
    match event.type:
        case "workflow_run.created":
            open_runs.add(event.workflow_run_id)
        case "workflow_run.status_ended":
            open_runs.discard(event.workflow_run_id)
```